**The `kubectl wait` timed out while I was stopping our Helm install of a Claude Enterprise MCP tunnel stack, and the release is still there. What now?**

The release remains because `helm uninstall` is chained to the wait with `&&`, so it runs only if the wait succeeds. The full sequence for a Helm install named `mcp-tunnel` is:

```bash
kubectl -n mcp-tunnel scale deployment/mcp-tunnel --replicas=0
kubectl -n mcp-tunnel wait --for=delete pod --timeout=330s \
  -l app.kubernetes.io/instance=mcp-tunnel,app.kubernetes.io/component=gateway &&
  helm uninstall mcp-tunnel -n mcp-tunnel
```

After a timeout, run `kubectl -n mcp-tunnel get pods` and check for a stuck pod before you run the commands again. Use the install's own cluster context, substitute its name if it isn't `mcp-tunnel`, and stop every install of the stack.